Halfway through a long Slack thread about a grant proposal, a researcher named Leo asks Claude to change to a model a friend mentioned. Claude answers that the model isn't available, and Leo wonders whether the thread is now stuck or has been moved to some substitute.

Neither has happened. In Claude Tag, Claude's Slack feature on Team and Enterprise plans, a request for a model that isn't on the organization's available list has a simple outcome: Claude says the model isn't available, and the thread stays on the model it was already using. Leo can confirm this in the footer of each reply, which names the model that handled it.

To find a model he can switch to, he asks for the list:

```text
@Claude what models can I use here?
```

He then names one of the listed models in the same thread.